During a long bookkeeping session, Diego's agent found an invoice-lookup tool early on and used it for many turns. Much later, his logs show the agent searching for the very same tool again, and he suspects a bug in his setup.

The repeat search is expected behavior of tool search in the Claude Agent SDK, the feature that loads tool definitions on demand instead of all at the start. Once the agent discovers a tool, that tool stays in context and remains available for subsequent turns. It lasts until the SDK compacts the messages in which the agent discovered it. After that compaction, the agent searches for the tool again the next time it needs it.

Diego can confirm this by checking whether a compaction came between the two searches. He has no need to re-register the tool or reload it by hand.